**Q: Want Claude in our own data center. Can anyone get it, and who do we ask?**

The offering you're describing is Claude via AWS AI Factories, and it isn't open everywhere. Anthropic's announcement of Dec 2, 2026 states that it is available to enterprises in approved geographies, so your location determines whether it's an option. To ask about running Claude in your own data center, contact your Anthropic account team. For background before that conversation: AWS builds and operates the dedicated deployment, Claude is served through Amazon Bedrock inside it, and your enterprise provides the data center space, power, and cooling.